To keep its database tidy, a research assistant app strips blank reasoning entries from stored replies. It also has a router that sends overflow traffic from Claude Fable 5.2 to Claude Fable 5. The developer wonders whether either habit is a problem.

The cleanup step should go. With Claude Fable 5.2, `thinking` blocks are passed back unchanged on every turn, including empty ones.

The router works but loses reasoning. Claude Fable 5 can't read Claude Fable 5.2's thinking blocks, so when a router or fallback moves a conversation that way, the API drops them and Claude Fable 5 runs without them. The request succeeds, and the dropped input tokens aren't billed. With the `thinking-binding-controls-2026-08-01` beta header, `input_transformations` lists each dropped block with `reason: "model_binding_mismatch"`. In the opposite direction, Claude Fable 5.2 reads Claude Fable 5's blocks.